A data analyst at a crypto exchange is asked whether the mismatch report can show which account and which chain each difference belongs to, and whether unsettled transactions are visible alongside it.

The TRES Finance `reconciliation` query, as the tres-recon-gaps skill in the TRES Finance plugin for Claude Code calls it, carries all of that. It returns `totalCount` and, for every result, these fields:

```graphql
results {
  id
  amount
  calculatedBalance
  state
  status
  gap
  belongsTo { id name identifier }
  asset { key identifier symbol platform }
  pendingTransactionsCount
  pendingTransactionsTotalAmount
}
```

The owner of the balance appears under `belongsTo`, with its id, name and identifier. The `asset` object gives key, identifier, symbol and platform. Pending activity is covered by `pendingTransactionsCount` and `pendingTransactionsTotalAmount`, and `gap` holds the mismatch itself.